`references/`, `assets/`, and `scripts/` are the optional folders that hold the supporting files of a custom skill for Claude. They sit next to `SKILL.md`, the skill's required instruction file. The `references/` folder contains additional documentation that Claude can read when needed. Templates, images, lookup tables, and schemas go in `assets/`. Executable code belongs in `scripts/`.

```text
brand-guidelines/
├── SKILL.md
├── references/
│   └── voice-and-tone.md
├── assets/
│   └── slide-template.md
└── scripts/
    └── check_contrast.py
```